**Q: Our startup script calls the Models API, the nightly job uses Message Batches, and requests set `inference_geo`. How much of that survives a move to Vertex AI?**

None of those three carries over. The Models API, Message Batches and `inference_geo` (the data residency parameter) are generally available on two platforms only: the first-party Claude API and Claude Platform on AWS, the Anthropic-operated offering with same-day parity. Google Cloud Vertex AI doesn't support them, and neither do Amazon Bedrock or Microsoft Foundry.

The advisor tool, a server-side tool, follows the same split but is in beta on the two platforms that have it. Keep those parts of your system on the Claude API or Claude Platform on AWS, or find a different approach on Vertex AI.